A continuous-improvement lead has to tell the plant manager which numbers to watch now that the team uses an AI skill to investigate defects. He wants measures tied to that work, not a general scorecard.

The `root-cause-capa` skill in Anthropic's Claude for Manufacturing plugin names two metrics for itself: CAPA closure time and first-pass yield. CAPA stands for corrective and preventive action, so the first metric concerns how long such an action takes to close. First-pass yield is the share of output that passes the first time.

The skill covers the step between "we found a bad part" and "we fixed the reason." It describes that step as slow, expert work, because the evidence sits in four systems that nobody looks at together. It ranks candidate causes and drafts the 8D, an eight-discipline report.